**"Don't over-explain" versus a model answer**

Two prompt edits could address a habit of over-explaining in Claude Sonnet 5. One adds a prohibition or a sample of the bloated style to avoid. The other adds a reply written at exactly the length and density the product wants. Extra instructions are a valid way to prevent specific kinds of verbosity, and the second style, known as a positive example, tends to work better than negative examples or "don't" rules.